**Where does Anthropic record why it refused an Entra token? The 401 body tells me nothing useful.**

Look in the Claude Console, on the authentication history page: `platform.claude.com/keys/workload-identity?tab=history`. When Workload Identity Federation (swapping a Microsoft Entra token for a Claude API access token) refuses an exchange, the response is an opaque `401` `authentication_error` with the message `Authentication failed`, and the deny reason appears on that page.

Once you have the reason, decode the Entra token and work through the four most common Azure-side causes:

- **Issuer:** `iss` differs from the registered `issuer_url`.
- **Lifetime:** the gap between `iat` and `exp` is longer than the issuer's `max_jwt_lifetime_seconds`.
- **Audience:** `aud` differs from the federation rule's `audience`.
- **Claim name:** the rule matches on a claim the token doesn't carry.